**I'm fairly sure the D&B Risk Analytics plugin for Claude has tools named for cyber risk and ESG, and not only for scores and financials. Can you confirm?**

You have it right. Dun & Bradstreet's D&B Risk Analytics listing in the Claude marketplace includes `RACyberRiskTool` and `RAESGTool`, along with `RADiversityTool`. On the scoring and financial side, the plugin lists `RAScoreAndRAtingsTool`, `RACompositeRiskScorecardTool`, `RARiskEngineTool` and `RAFinancialTool`. One spelling detail is easy to miss: the listing writes `RAScoreAndRAtingsTool` with a capital "A" in "RAtings". These seven belong to the set of 24 tools listed for D&B Risk Analytics.